A cleaning company sells a regular service and a move-out package that includes everything in the regular one plus extras. Its developer is about to retype the whole task list for the second product. Anthropic's customer support agent guide meets a similar pair in its Python car insurance example for Claude Opus 5.6. The block for the specialized product refers to the standard coverages in a phrase and lists only the additions. This excerpt of `STATIC_ELECTRIC_CAR_INSURANCE` shows the approach:

```text
offering tailored protection for your high-tech investment. In addition to standard coverages, we offer:
- Safeguarding expensive battery systems
- Covering home charging equipment
- Adapting to the rapidly evolving world of electric vehicles
```

The constant is enclosed in `<static_context>` tags and joined into the same prompt as `STATIC_CAR_INSURANCE`, where the standard coverages are spelled out. The move-out block can likewise name just its extras, such as oven and cabinet cleaning.